**Administrator's checklist for rolling out Claude Code 2.1.331**

Claude Code 2.1.331 was released on November 23, 2026. Four of its items concern people who manage settings, sign-in and telemetry for an organization.

1. **Check the Windows registry before upgrading.** The release changed start-up on Windows machines that keep managed settings in the registry. A policy under `HKLM` outranks `managed-settings.json`, and a broken value there can stop Claude Code from starting.

2. **Decide which plugin marketplaces may auto-update.** The release announced that a later one, on or after November 30, 2026, would make marketplaces listed in managed `extraKnownMarketplaces` auto-update by default. To opt a marketplace out, put this on its entry:

   ```json
   "autoUpdate": false
   ```

3. **Review sign-in on the Claude apps gateway.** The new `oidc.groups_jsonpath` setting reads groups from the matching entries of a list of objects. It accepts a small subset of JSONPath (RFC 9535), not the whole language. The release also added `CLAUDE_GATEWAY_IDP_CONNECT_BY_HOSTNAME=1`: with `oidc.use_proxy: true`, sign-in requests hand the proxy the hostname of an `https` identity provider (IdP) even when `NO_PROXY` is set.

4. **Update trace queries.** The `claude_code.llm_request` trace spans gained `gen_ai.usage.*`, `gen_ai.response.model` and `gen_ai.operation.name`. Anyone charting tokens should know that `gen_ai.usage.input_tokens` already includes prompt cache tokens, so adding cache tokens on top of it counts them twice.